Reading, changing and removing a single memory are three operations that share one URL in Claude's beta Memory Stores API. Retrieve a Memory uses GET, Update a Memory uses POST, and Delete a Memory uses DELETE. Each request needs two identifiers, one for the memory store and one for the memory, placed in the path `/v1/memory_stores/{memory_store_id}/memories/{memory_id}`.